Students who cram through the night before an exam score worse, according to Anthropic's claude-for-legal `/law-student:study-plan` skill. For that reason its short-notice schedule keeps hard drilling off the day before the exam and reserves the final 2-3 days for tapering and sleep. Before that taper, the rhythm is daily MBE blocks, essays on alternate days and a weekly simulated exam. This pattern is the skill's cram mode, which applies with under four weeks to go.